**I'm writing a parser for Claude dream objects. What do the inputs, outputs and usage parts look like?**

In the example `BetaDream` object that the Claude API's Cancel a Dream endpoint (`POST /v1/dreams/{dream_id}/cancel`) returns, those parts look like this, with placeholder values:

```json
{
  "inputs": [{"memory_store_id": "x", "type": "memory_store"}],
  "output_behavior": {"type": "create_new"},
  "outputs": [{"memory_store_id": "memory_store_id", "type": "memory_store"}],
  "usage": {
    "cache_creation_input_tokens": 0,
    "cache_read_input_tokens": 0,
    "input_tokens": 0,
    "output_tokens": 0
  }
}
```

Both `inputs` and `outputs` are arrays, and each example entry pairs a `memory_store_id` with `type` `"memory_store"`. The `output_behavior` field is an object whose `type` is `create_new` here, and `usage` holds four token counts that can still change after a cancel response. A dream is an asynchronous job that reorganizes a memory store. Keep the parser easy to update, because the Dreams API is in research preview.